**Do I need to open a file handle and write the bytes myself when saving a PDF that an Agent Skill produced?**

The Python SDK for the Claude API handles that. `client.files.download(file_id=file_id)` retrieves the Skill-generated file through the Files API, and the returned object offers `write_to_file(output_path)`, which puts it on disk. Set `file_id = None` before you scan the Messages API response for the ID, and guard the download so that it runs only when an ID was found:

```python
import tempfile
from pathlib import Path

if file_id:
    output_path = Path(tempfile.gettempdir()) / "invoice_template.pdf"
    file_content = client.files.download(file_id=file_id)
    file_content.write_to_file(output_path)
```

This example saves to the system temp directory. The ID itself comes from the output items in the response's `bash_code_execution_tool_result` block.